Wei was just made an owner of his company's top-level Claude console. He tries to sign in to the marketing department's Claude Enterprise organization to help with a project and finds he has no access.

That is how Claude centralized management, a beta on Enterprise plans, works. A parent organization owner or admin role applies to the parent, which represents the company. It doesn't add the person to any child organization, such as marketing's, and doesn't let them sign in to one. To work inside marketing's organization, Wei needs to be added to it like any other user.

His role does give him a view across organizations by another route. Parent owners and admins can audit configuration and view compliance data across child organizations through the API, so checking how marketing's organization is configured is possible that way.